The developer of a language-tutoring website wants a button that lets learners enter with their Claude account, and she needs a list of tasks for the sprint board. Signing in with Claude, a beta feature of Claude Platform, does this through an OAuth app, and the work runs in six steps:

1. Choose a client type: confidential if the app has a back end, public for a desktop, mobile, or CLI app without one.
2. Create the OAuth app in the Claude Console.
3. Set up client authentication, which a public client skips.
4. Write the sign-in code that uses the app.
5. Test it.
6. Publish it.

The first three steps together produce the OAuth app in the Console. The code comes after them because it uses that app.